Whether to use one call or two is a choice developers have when launching rubric-graded work in Claude Managed Agents (beta). The two-call path creates a session first and then delivers `user.define_outcome`, the event that defines the goal, through `client.beta.sessions.events.send` in Python. The one-call path skips the separate send by including a single such event when the session is created. That create-request field is `initial_events`, which Java and PHP call `initialEvents` and which C# and Go call `InitialEvents`.